The Docker route for the OpenShell gateway is described in an appendix of the openshell-policy reference implementation, found at `managed-agents/self-hosted-sandboxes/openshell-policy` in Anthropic's claude-quickstarts repository. It runs the NVIDIA OpenShell gateway in Docker on machines where OpenShell's host binaries cannot run, for example macOS with endpoint protection. Taking this route replaces the usual first step of running the `../openshell` demo. The machine needs Docker, `jq`, Python and the `ant` CLI, and it needs nothing of OpenShell's installed.